`telegram-channel-announcement` is one of the 12 Agent Skills in Telegram Posts Skills - Automations.app, a plugin on the Claude marketplace. The skill drafts a new Telegram post or improves an existing one. Five kinds of post fall within its scope: a channel announcement, a product update, an event reminder, a service launch, and a breaking operational notice. The plugin's listing says the skill does this work using dated, verified facts.